Rafael, a machine learning engineer, switched Claude Code to a model newer than Claude Opus 4.6. Claude now replaces his scripts without opening them first, yet it still has to open a Jupyter notebook before replacing it. He wonders if something is misconfigured.

Both behaviors are expected from the Write tool. Claude Opus 4.6, Claude Haiku 4.5, and older models always need to read an existing file before overwriting it. Other models can overwrite an unread file when two conditions hold: reading it wouldn't need a permission prompt, and the Read tool is available. Claude might still need to read a file outside the working directories first. Some files require the read on every model, such as Jupyter notebooks and files Claude has read only partially with a `PARTIAL view` notice. Rafael's notebook falls in that group.